**Is deleting a Claude Managed Agents session always blocked while a workflow is unfinished? I'd like to rely on that as a safety check.**

Don't rely on it. In Claude Managed Agents (beta), archiving or deleting a session with an open workflow run (a background execution of the agent's multi-agent program) might return 400, whatever the session's status, and `error.details.error_code` can be `"workflow_run_open"`. The same request might also succeed. The dependable sequence is to ask the agent to stop its runs, or wait until each run has ended, and then send the archive or delete once the session is `idle`. Waiting on a paused run can be slow, because a paused run ends by itself only when its lifetime passes.